Mei has five customer meetings most days and skims old email threads in the minutes before each one. With her calendar, email and Salesforce connected to Claude, a scheduled task, meaning a request Claude runs on a recurring schedule, can do that prep. An example named Weekday call briefs runs on weekdays at 7:30 AM with this request:

```text
Write a brief for each meeting on my calendar today with anyone outside my company. Say who is attending, how our last email thread ended, and which opportunities are open in Salesforce, and name the source of each point. Put the briefs in one doc. Don't send or schedule anything.
```

Internal meetings are skipped, everything lands in a single doc, and the last sentence instructs Claude only to write. Because each point names its source, Mei can verify it before using it on a call.